Marisol maintains a logistics backend. Earlier this morning she started two long multi-agent jobs in Claude Code, and now she wants to know which one finished and to cancel the one she launched by mistake.

Those jobs are dynamic workflows: JavaScript scripts, written by Claude, that orchestrate many subagents. They execute in the background, so her session has stayed responsive the whole time. To see them she types:

```text
/workflows
```

The command works at any moment and lists both running and completed workflows. Selecting one opens its progress view. To cancel the mistaken run she doesn't need to open it: she highlights it in the list and presses `x`. On a day when her session contains only a single run, `/workflows` skips the list and takes her straight into that run.